Cloning and pushing repositories from a Claude Code self-hosted runner requires port 443 or 22 open to every git host the sessions use, for example a GitHub Enterprise host or `github.com`. This holds for deployments without a self-hosted Agent Proxy, in the public beta for Team and Enterprise plans. An operator who wants to drop the `github.com` path can have that traffic sent through `api.anthropic.com`, as long as the runner neither uses `--push-outcome-on-release` nor pushes from a `post-session` hook. The flag that reroutes it is `--use-anthropic-git-proxy`.